The wildcard `mcp__weather__*` in `allowedTools` covers every tool exposed by a Claude Agent SDK MCP server registered under the key `weather`. `allowedTools` (`allowed_tools` in Python) is the option that pre-approves tool calls. When a server has more than one tool, the wildcard is an alternative to listing each tool's fully qualified name individually. In this TypeScript example, `weatherServer` is a server built with `createSdkMcpServer`:

```typescript
options: {
  mcpServers: { weather: weatherServer },
  allowedTools: ["mcp__weather__*"]
}
```